**Q: How do I tell tabular-review which columns I want? Do I have to write a config file by hand?**

You don't have to. The tabular-review skill in the corporate-legal plugin of Anthropic's claude-for-legal repository offers two paths to a schema, which is the typed set of columns for the review. On the first path you pick a template from `references/`, where the M&A diligence standard is the default. On the second path you describe the columns in natural language, and Claude is told to structure them into the typed schema. To start from the M&A template, run:

```
/corporate-legal:tabular-review --template ma-diligence
```